A geology consultancy's survey-summary tool shows progress checkpoints, and its developer wants no single Claude API call to run longer than about 20 minutes.

The setting for this is the server timeout, which is how long the API works on one request. Its default is 60 minutes. To shorten it, the tool sends the beta header of Resumable Messages, `resumption-2026-10-08`, and adds a top-level field to the request body:

```json
"server_timeout_minutes": 20
```

The value must be an integer from 15 to 60, so 10 and 90 are both outside the range. The field can lower the timeout but can't raise it past the default. Resumable Messages is in beta. With it enabled, a request that reaches the timeout can stop earlier than the set value, and a stop that returns a resumption token can be continued by another request.